**From coordinates to a five-period forecast in Go**

Turning a latitude and longitude into a forecast takes the Model Context Protocol (MCP) tutorial's Go weather server two National Weather Service calls. A points lookup comes first, and its `properties.forecast` field supplies the address of the actual forecast, which the server then retrieves. At most 5 upcoming periods are returned, separated by `\n---\n`. The tool that does this is `get_forecast`. In its code, `NWSAPIBase` is `https://api.weather.gov` and `makeNWSRequest` is the server's request helper.

```go
pointsURL := fmt.Sprintf("%s/points/%f,%f", NWSAPIBase, input.Latitude, input.Longitude)
pointsData, err := makeNWSRequest[PointsResponse](ctx, pointsURL)
// ...
forecastURL := pointsData.Properties.Forecast
```